**When I run diligence issue extraction in the Corporate Counsel Plugin, it reads every document in the data room, right?**

Not necessarily. In Anthropic's Corporate Counsel Plugin (`corporate-legal`, from the claude-for-legal repository), issue extraction applies materiality thresholds, meaning limits on what is significant enough to review. If the threshold says to cover the top N documents by value, the skill does not read every document. The command in question is:

```
/corporate-legal:diligence-issue-extraction [folder]
```

It reads documents from the VDR (virtual data room) and extracts issues in your house format, by category. Before treating the results as complete coverage of the data room, check which threshold applied. The output is a draft for attorney review.